**Reference: the Claude Code Bash tool after the April 2026 releases**

The Bash tool runs shell commands for Claude Code, subject to allow rules, deny rules and, where it is in use, the sandbox. Across three releases in April 2026 it took on search duties and gained stricter checks.

**New search role.** Release 2.1.113 (April 17, 2026) changed the CLI to spawn a native Claude Code binary, shipped as a per-platform optional dependency, instead of bundled JavaScript. In 2.1.117 (April 22, 2026), native builds on macOS and Linux dropped the `Glob` and `Grep` tools in favor of embedded `bfs` and `ugrep` available through Bash. The result was faster searching with no separate tool round-trip. Windows builds and npm-installed builds were unchanged.

**Stricter checks.**

| Situation | What changed | Release |
|---|---|---|
| A denied command wrapped in `env`, `sudo`, `watch`, `ionice`, `setsid` or a similar exec wrapper | Deny rules began matching it | 2.1.113 |
| `find -exec` or `find -delete` under `Bash(find:*)` | Auto-approval stopped | 2.1.113 |
| `/private/{etc,var,tmp,home}` paths under `Bash(rm:*)`, macOS only | Treated as dangerous removal targets | 2.1.113 |
| `rm` or `rmdir` on `/`, `$HOME`, or other critical system directories under sandbox auto-allow | The dangerous-path safety check was no longer bypassed | 2.1.116 (April 20, 2026) |

The two removal entries cover different routes to approval. The macOS entry concerns an allow rule that a user wrote, and the 2.1.116 entry concerns the sandbox's own auto-allow.